The docker-memory demo in Anthropic's claude-quickstarts repository has a short list of prerequisites: Docker, `jq`, and the `ant` CLI at version 2.0 or later. Authentication is either a one-time `ant auth login` or an `ANTHROPIC_API_KEY` exported in your shell. Python is not needed on the host, since the SDK lives in the container image. The CLI installs with Homebrew:

```sh
brew install anthropics/tap/ant
```